Subframe, the UI design plugin in the Claude marketplace, learns a user's preferences, according to its listing. The listing also describes design documents, which are records of the design decisions a user has made. Because those decisions are written down in design documents, new screens created in Subframe build on them.